**Zoom's hosted MCP server: an introduction**

The Zoom plugin is a partner-built Claude plugin for planning, building and debugging Zoom integrations, kept in the anthropics/knowledge-work-plugins repository on GitHub. Its zoom-mcp skill describes the Model Context Protocol (MCP) as standardizing how AI systems connect to external tools and data sources. Zoom takes part by hosting MCP surfaces that a client can discover and then call over the protocol.

The surface named Zoom MCP can be reached over two transports, and the skill ranks them. Streamable HTTP is the recommended one, at `https://mcp-us.zoom.us/mcp/zoom/streamable`. SSE is the fallback, at `https://mcp-us.zoom.us/mcp/zoom/sse`.

According to the skill, the current Zoom MCP surface is centered on four capabilities:

1. semantic meeting search
2. meeting asset retrieval
3. recording resource retrieval
4. Zoom Docs creation from Markdown

Three of the four find or fetch material, and the fourth creates a document.

That list describes the present shape of the surface, and tools can be added or removed. The skill's instruction to client authors is direct: "Do not hardcode tool counts in client logic." A client should instead use the response to the MCP protocol's `tools/list` request, which the skill calls the current source of truth. That response is the authority for tool names, for their descriptions, for their parameter schemas, and for any tools that have been newly added or removed.